The `allowed_callers` field in a Claude API tool definition makes the tool callable from within code execution when it lists `code_execution_20260120`. Paired with the code execution tool, it enables programmatic tool calling, where Claude's code calls your tools. This Python SDK request uses `claude-opus-5-6`:

```python
client = anthropic.Anthropic()

response = client.messages.create(
    model="claude-opus-5-6",
    max_tokens=4096,
    messages=[
        {
            "role": "user",
            "content": "Query sales data for the West, East, and Central regions, then tell me which region had the highest revenue",
        }
    ],
    tools=[
        {"type": "code_execution_20260120", "name": "code_execution"},
        {
            "name": "query_database",
            "description": "Execute a SQL query against the sales database. Returns a list of rows as JSON objects.",
            "input_schema": {
                "type": "object",
                "properties": {
                    "sql": {"type": "string", "description": "SQL query to execute"}
                },
                "required": ["sql"],
            },
            "allowed_callers": ["code_execution_20260120"],
        },
    ],
)
```